**`thinking_delta` timing on Claude Opus 5.6 and Claude Sonnet 5.6**

`thinking_delta` events are the streamed updates of a `thinking` block in the Claude Messages API. On Claude Opus 5.6 (`claude-opus-5-6`) and Claude Sonnet 5.6 (`claude-sonnet-5-6`), they do not bring summary text while the model is still thinking. A block's summary is sent after that block's thinking ends, and a block may get no summary at all. In the meantime, a client should count empty `thinking_delta` events as progress so that it does not time out.